An employment attorney at a software company completed her setup some time ago, and her filled-in answers still sit in an older location. She would rather not answer every question a second time. The `cold-start-interview` skill of the claude-for-legal `employment-legal` plugin handles this with a migration step. It applies when a populated CLAUDE.md, meaning one with no `[PLACEHOLDER]` markers, exists at the old cache path but not at the config path:

```
~/.claude/plugins/cache/claude-for-legal/employment-legal/*/CLAUDE.md
~/.claude/plugins/config/claude-for-legal/employment-legal/CLAUDE.md
```

The first line is the old cache path and the second is the config path. When those conditions hold, the skill tells Claude to copy the cached file to the config path and to tell her what was migrated. She triggers the check by running `/employment-legal:cold-start-interview`.